The knowledge cutoff of a Claude model, meaning the date its training data reaches, marks where its answers about events can become unreliable. If a user asks about events more recent than that date, the model may not have accurate information. Claude Opus 4.8 was trained on data up until January 2026, so its answer to a question about something that happened in March 2026 may be inaccurate.